**Which non-interactive Claude Code sessions other sessions can reach**

Whether a headless worker can be messaged by your other Claude Code sessions depends on whether it has an inbox socket, the endpoint where cross-session messages are delivered. A worker that is missing from the agent list and never gets messages may have been launched in bare mode, where Claude Code skips binding the socket. An ordinary non-interactive run does get one, which is why a long job started with `claude -p` is both listed and reachable. Messaging needs Claude Code v2.1.224 or newer (v2.1.234 or newer on native Windows).